A podcast hosting startup's on-call engineer picks up a handoff note: "cert swap for the Claude link, admin page shows two live certs, not sure what next."

When **Certificates** on a Claude Enterprise MCP tunnel's page lists two certificate authorities (CAs) that aren't revoked, including expired ones, the tunnel is at its limit. The first matching case decides:

1. A replacement is partway done, and setup didn't stop at the limit: continue it with the recorded old fingerprint, and make no room.
2. Two clusters or Docker Compose first hosts each use one CA: remove one install.
3. Anything else: revoke an unused certificate.

She therefore needs to learn how the last setup run ended. If it stopped at the two-certificate limit, she shouldn't begin the procedure again. She makes room, then resumes at **Run setup** with the old fingerprint from the records.